"Answer sheets vanish after quiz night" is the line a pub-trivia app's developer wants to print in the host guide. The PHP backend uploads each sheet for Claude with a six-hour limit:

```php
use Anthropic\Core\FileParam;

$sheet = $client->files->upload(
    file: FileParam::fromString($content, 'answers.txt', contentType: 'text/plain'),
    expiresInSeconds: 21600,
);
```

That sentence promises more than the setting does. In the Files API on Claude Platform, `expiresInSeconds` (Anthropic PHP SDK 0.43.0 or later, no beta header) sets when a file expires, counted from the upload, and a message that references the sheet afterwards fails. Expiry is not a guaranteed-deletion control. Before relying on it for data handling, or telling hosts that the sheet is gone, the developer should read the File expiration section of the Files API documentation on platform.claude.com. The guide can accurately say that the app's questions against a sheet stop working after six hours.